Zero Data Retention (ZDR) and in-tenancy deployment are two options that Anthropic suggests lawyers weigh against the sensitivity of a matter handled with Claude. ZDR is offered to API customers on eligible endpoints and models, as an alternative to the standard 30-day retention. In-tenancy deployment means using Claude through AWS Bedrock or Google Cloud Vertex AI. That choice changes where the data resides and whom the customer contracts with, but it does not by itself switch off safety monitoring. Anthropic offers these points as its perspective, not as legal advice.